**The `range` check**

`range` is a validation kind in Anthropic's clinical-note-extract skill, which lives in the anthropics/healthcare repository and extracts variables from clinical notes. Its parameters are `min`, `max` and an optional `unit`. It flags any extracted `value` outside `[min, max]` and flags a unit mismatch. Since the extraction worker captures a number's unit as the note wrote it, the expected unit belongs in `check.unit` if mismatches should be flagged.

```json
"fev1_pct":    { "desc": "FEV1 as percent of predicted, post-bronchodilator if both reported",
                 "check": {"kind": "range", "min": 5, "max": 150, "unit": "%"} }
```